Getting individual video frames out of a Zoom Video SDK session on Windows, so they can be saved to disk or turned into RGB pixels, begins with a subscription in the form `GetVideoPipe()->subscribe(resolution, delegate)`. Once subscribed, the delegate is handed frames through `onRawDataFrameReceived()`, where the Y (luminance), U and V (chrominance) buffers can be written out or converted. This subscribe, receive, then write-or-convert sequence is how the Raw Video Capture example in the partner-built Zoom plugin of anthropics/knowledge-work-plugins sums up its workflow.